**Q: Our Claude workshops went great, but I worry usage will fade once the buzz dies down. What makes it stick?**

The Habit phase of a rollout addresses this, aiming for Claude to be already running when users sit down in the morning. Two moves matter. First, get every user one scheduled task, a saved prompt that Claude runs automatically, such as a daily pipeline digest or a weekly report. Run one yourself and check its first output before asking champions to teach it. Second, attach Claude to rituals your teams already have: make a Claude-generated digest the standard for the weekly pipeline review, and a Claude-assembled first draft the standard for the monthly board deck.